**How to build a help center bot with citations (Claude API, Python SDK)**

These steps follow the Claude Cookbook's Citations notebook, which builds a support bot for a made-up company, PetWorld. The notebook uses `claude-sonnet-5-5`, and citations are supported on all current Claude models.

**1. Create the client.**

```python
import os
import anthropic

client = anthropic.Anthropic(api_key=os.environ.get("ANTHROPIC_API_KEY"))
MODEL = "claude-sonnet-5-5"
```

**2. Wrap each article in a document block.** A document block is a content block of type `document`. For plain text, its `source` holds the raw text, and citations are switched on in the block itself. With `documents` as a list and each article's `title` and `body` read from its file:

```python
documents.append(
    {
        "type": "document",
        "source": {"type": "text", "media_type": "text/plain", "data": body},
        "title": title,
        "citations": {"enabled": True},
    }
)
```

**3. Send the documents, then the question.** The notebook puts all documents in one user message and the question in the user message after it. `SYSTEM_PROMPT` below stands for a string that tells Claude it is a PetWorld support bot and should give short, helpful answers, and `QUESTION` holds the customer's question.

```python
response = client.messages.create(
    model=MODEL,
    max_tokens=2048,
    system=SYSTEM_PROMPT,
    messages=[
        {"role": "user", "content": documents},
        {
            "role": "user",
            "content": [{"type": "text", "text": f"Here is the user's question: {QUESTION}"}],
        },
    ],
)
```

**4. Read the result.** The response carries structured citation data alongside the text. The answer arrives as several text blocks in `response.content`, not as one string. A block that is backed by an article has a `citations` list, and that list can contain more than one citation.